**Hiding, gating or opening a connector for one team in Claude Enterprise**

An admin on a Claude Enterprise plan who wants a team not to see a connector picks "Blocked" for it in that team's custom role. To require confirmation of every call, the choice is "Needs approval," and to let members skip confirmation by setting their own approval, it is "Always allow." Each of those applies across all of the connector's tools. When tools need different treatment, "Custom" is the option. All four appear in the connector's row on the role's Connectors tab, in Organization settings > Roles, and the organization-wide tool policy stays the ceiling.